With `user_profile_ids[]`, a call to the Admin API's `GET /v1/organizations/external_storage` is narrowed to particular customers. The endpoint lists buckets registered for Enterprise Frontier Safeguards (EFS), called External Storage. The filter accepts up to 10 user profile IDs, each looking like `uprof_011CZkZCu8hGbp5mYRQgUmz9`. An entry left empty matches the storage that the calling organization holds itself.